On a Friday afternoon, Hannah, the on-call operations engineer at an online retailer, notices the word "deprecated" attached to an endpoint that her nightly inventory job calls to look up an MCP tunnel. She wonders whether the job will fail tonight and whether she must rewrite it before leaving.

An emergency rewrite is not required. The job calls `GET /v1/organizations/tunnels/{tunnel_id}`, the Get Tunnel endpoint of Anthropic's Admin API. Existing integrations continue to work during the migration window with the beta header `anthropic-beta: mcp-tunnels-2026-05-19` and the `org:manage_tunnels` scope. If her job already uses those two values, it keeps running for now.

The allowance is temporary, because the endpoint will be removed after the migration window. Hannah should file a ticket to move the job to `/v1/tunnels` on the Claude API, which uses the `mcp-tunnels-2026-06-22` header and a WIF token carrying `workspace:manage_tunnels`.